During a weekend hackathon, a student's stargazing-trip planner keeps pausing for permission, and he wants a few lines that say yes to whatever is pending.

In Claude Managed Agents (beta), an idle event's `stop_reason.event_ids` lists the pending calls, and each ID can be passed as `tool_use_id`. With `stop` holding that `stop_reason`, this Python goes inside the event loop of his tool confirmation handler:

```python
for event_id in stop.event_ids:
    client.beta.sessions.events.send(
        session.id,
        events=[
            {
                "type": "user.tool_confirmation",
                "tool_use_id": event_id,
                "result": "allow",
            }
        ],
    )
```

Use it only when the session has no custom tools and doesn't run in a self-hosted sandbox. A subagent's idle event can also precede its call events on the primary stream, and confirming that early can return a 400 error. Answering each call when its event arrives with `evaluated_permission` of `ask` avoids this.